**Why an Agent SDK hook fires on every tool call**

If a Claude Agent SDK callback meant for file edits is also running on shell commands and other tools, check whether its registration lacks a filter. With no pattern given, callbacks execute each time the event occurs, in Python and TypeScript alike. The recommended practice is to name the specific tools whenever you can. In this TypeScript registration, your `myCallback` function is scoped to Write and Edit calls:

```typescript
hooks: {
  PreToolUse: [{ matcher: "Write|Edit", hooks: [myCallback] }]
}
```

The field doing that scoping is `matcher`.